**p99 latency in Claude API agents**

p99 is the 99th-percentile task time, the slowest waits an agent's users experience. Token management, model choice, effort and thinking settings on the Claude API shorten p50 (the median) and p90, but none of them bounds p99. The extreme cases often come from erroneous trajectories: a call that stalls, a reply that runs on, or a loop that keeps looking things up. Containing them takes explicit limits on the agent's longest tasks.